Kwame was made an Admin in his logistics company's Claude Enterprise organization. Inviting new dispatchers works fine, but when finance asks him to check the bill and raise a cap, he can't do either and suspects something is broken.

Nothing is broken, because the three admin roles in Claude Enterprise carry different powers. An Admin can manage members, for example by inviting them, but not billing. Editing caps and viewing billing are limited to Owner and above. An Owner can take every admin action except granting or removing the Primary Owner role, and the Primary Owner can take all of these actions. Kwame should pass the finance request to an Owner or the Primary Owner, or he needs the Owner role himself. Even as an Owner, he could not grant or remove the Primary Owner role.